**Q: I want to try an Anthropic API beta in Claude Code, but I sign in with a claude.ai subscription. I understood beta headers need an API key, so am I out of luck?**

You aren't. The API key requirement belongs to the `--betas` flag. The `ANTHROPIC_BETAS` environment variable also works with a claude.ai subscription.

Give it a comma-separated list of extra `anthropic-beta` header values, and Claude Code includes them in its API requests (the names below are placeholders):

```bash
export ANTHROPIC_BETAS="first-beta-name,second-beta-name"
claude
```

Claude Code already sends the beta headers that it needs for its own features, so you don't list those. The variable exists for opting into an Anthropic API beta before Claude Code adds native support for it.